Cowork Session Fixer, a plugin in the Claude marketplace, works on two operating systems: Windows and macOS. Its listing names both platforms alongside the plugin's purpose, which is to fix the Claude Cowork bug that reports "RPC error: process with name already running" by detecting orphaned session processes and clearing them.